**I'm building a little dashboard that should update when a Zoom call kicks off, when people come in, and when it wraps up. Which events should I be listening for?**

Three meeting events in the common-events table of the Zoom plugin's `setup-zoom-webhooks` skill (anthropics/knowledge-work-plugins) match those moments:

| Event | Meaning |
|---|---|
| `meeting.started` | A meeting has started |
| `meeting.participant_joined` | A participant joined a meeting |
| `meeting.ended` | A meeting has ended |

Your handler finds the event name in the `event` field of the webhook's JSON body, so the dashboard can react differently to each one. These are the common meeting events only. For the complete list of event types, the skill points to its `references/events.md` file.